**Q: I'm an Owner. Our developers want Remote Control for Claude Code, and the admin settings page shows a Zero Data Retention banner. How do I switch the feature on?**

You can't. A Zero Data Retention banner in the Claude Code admin settings, at claude.ai/admin-settings/claude-code, means Remote Control isn't available for your organization, and an Owner has no way to turn it on. Remote Control is the feature that connects claude.ai/code or the Claude mobile app to a session on a developer's own machine. This is one of the causes behind the error "Remote Control is disabled by your organization's policy". It differs from the ordinary Team and Enterprise situation, where the feature is merely off by default and an Owner can enable it.